A Windows purge of the closed Claude Science desktop app that removes nothing on a version before 0.1.73 can be traced to the `--yes` flag, which those versions reject:

```
claude-science uninstall --purge --yes
```

On version 0.1.73 or later, the default data folder, `%USERPROFILE%\.claude-science\`, survives a purge when the data directory lies outside it and the command uses `--quiet` with no `--yes`.